**Q: Quick one: API fields for sharing skills with a group, and for charts inside conversations?**

Use the Compliance API endpoint `GET /v1/compliance/organizations/{organization_id}/settings` and read two Booleans.

`group_skill_sharing_enabled` reports whether members can share skills and plugins with groups. Plugins are included even though the name mentions only skills. Sharing skills with the whole organization is a different field, `org_wide_skill_sharing_enabled`, and if the response has `claude_ai_skill_publish_policy`, use that setting in its place.

`inline_visualizations_enabled` matches the admin setting "Inline visualizations". It reports whether Claude can show interactive charts and diagrams in a conversation.